# Notes for a new teammate: the duplicate credential error

You'll soon edit Bundle credentials through the Claude Tag API, which is in beta and limited to Claude Enterprise organizations. A Bundle holds, among other things, credentials, and each credential has a secret, `allowed_hosts` and `path_prefixes`.

Learn the statuses first. Credential errors are `400` with three exceptions: `credential_already_exists` and `credential_host_in_use` return `409`, and `create_outcome_unknown` returns `503`. The second of these means that a read-only credential in the Bundle covers one of your hosts. The first is the one that tempts people into damage, so the rest of this note is about it.

```text
another credential of the bundle has the same allowed_hosts and path_prefixes
```

Ask yourself whether you just resent an add request. If so, the match is usually the credential that your first attempt created, and you're done. If not, read the credential identified by `error.details.credential_id` before you touch it. A colleague's secret may be in there, and you have no way to restore it.

Suppose you've read it and yours should take over. Compare the two types.

When they match, update the existing credential with your secret and settings, and set every optional field that you don't use to `null`. If the error came from updating a different credential, that other one can now be deleted.

When they differ, you have to delete the existing credential and send your request again. The deletion is permanent, and the new request may still be refused for some other reason.

Finally, a refused update doesn't move anything: the credential that you tried to update still has the hosts and paths it had before.